An SEO audit product shows customers how many tokens each site crawl used. The agent runs on `claude-sonnet-5-6` with a task budget, the beta token allowance for an agentic loop that is enabled by the header `task-budgets-2026-03-13`. The developer needs a number for the dashboard.

Responses do not report the remaining budget, so the way to track spend client-side is to add up token usage across every request in the loop.

That sum may not match the countdown Claude is following. The countdown reflects tokens Claude has processed in the current agentic loop, and not tokens resent between requests. If the crawler sends the full conversation history with each follow-up request, its own count might differ from the budget Claude is tracking. The dashboard should present the sum as measured usage, without treating it as a copy of the model's countdown.